Henrik looks after a shared class library that several in-house applications at a furniture manufacturer consume. To keep it usable by all of them, the library targets a common .NET API baseline rather than one recent runtime. He had been running a separate little service just to call Claude on the library's behalf. The Anthropic C# SDK added support for .NET Standard 2.0 in version 10.4.0, released on 2025-11-25. .NET Standard 2.0 is a specification of APIs that multiple .NET implementations share. If his library targets it, Henrik should reference version 10.4.0 or later of the `Anthropic` NuGet package and call Claude from the library directly. Versions 10.3.0 and earlier came before that support was added.